Following an old tutorial, Dmitri presses Ctrl+Z to take back text he has just deleted from his prompt, and the whole program vanishes to the shell instead. A second tutorial recommends a different key, which adds to his confusion.

The shortcut for prompt input undo in Claude Code moved twice during the 1.0 releases:

- 1.0.33 introduced undo as Ctrl+Z and the vim `u` command.
- 1.0.44 changed Ctrl+Z to suspend Claude Code and made undo Ctrl+U.
- 1.0.45 updated undo to Ctrl+_, to avoid breaking existing Ctrl+U behavior and to match zsh's undo shortcut.

Dmitri's session was suspended, and he resumes it by running:

```bash
fg
```

As of 1.0.45, the key he wanted for undoing prompt input was Ctrl+_.